**Q: `token_endpoint_auth` in Anthropic's vault credentials data source for Terraform: what's inside it?**

It holds three nested attributes: `client_secret_basic`, `client_secret_post` and `none`. All three are read-only, and none of them has attributes of its own. The full path is `items.auth.mcp_oauth.refresh.token_endpoint_auth` in the `anthropic_beta_vault_credentials` data source, which lists the credentials in a vault and ships with the Anthropic Terraform provider (`anthropics/anthropic`, public beta). The enclosing `refresh` attribute is the refresh token configuration of an MCP OAuth credential, if that credential supports token refresh, and it also contains `client_id`, `resource`, `scope` and `token_endpoint`.